**Q: We tag each memory store with the end user it belongs to. I figured I could pass that tag to `anthropic_beta_memory_stores` in Terraform and get back only that user's stores. Can I, and what are the limits on tags?**

Filtering that way isn't possible: lists of memory stores can't be filtered by metadata. The `anthropic_beta_memory_stores` data source in the Anthropic Terraform provider (public beta) does return `metadata` on each object in `items`. It is a Map of String holding key-value pairs for your own use, and the end user that a store belongs to is one such use. A store has at most 16 pairs. Keys are 1 to 64 characters long, and values are at most 512 characters.